A person can reason through a decision aloud with Claude, request a summary of the plan, and later reopen the same chat to speak a follow-up message into the message box. The first part uses voice mode, Claude's spoken conversation, and the last part uses dictation. The handoff works because Claude stores a voice conversation as text like any other chat. Claude can also use memory and past conversations, which lets you pick up where you left off.